**Claude for case chronologies in legal discovery**

Claude can build case chronologies and identify document patterns across large legal discovery productions. It synthesizes information across multiple documents, and when that ability is paired with a lawyer's expertise, the combination can surface patterns that might take days to identify manually. Claude accelerates the review process and does not replace it, so the lawyer still verifies dates, citations and quotes before anything goes into a filing.